Shared Claude plugins, which colleagues on Team and Enterprise plans pass to each other from Customize > Plugins, are view-only. A recipient can enable the plugin and use it but has no way to edit its contents. Someone who wants different behavior has two routes: ask the person who built the plugin, or build their own version. Updates flow from the owner: after the owner changes the plugin, each recipient automatically receives the new version at next use.